`nda-review` is a reference skill in the commercial-legal plugin, also called the Commercial Counsel plugin, in Anthropic's claude-for-legal GitHub repository. It performs fast triage of inbound non-disclosure agreements (NDAs), sorting each one into GREEN, YELLOW or RED. The point of the sorting is that a team spends lawyer time only on the NDAs that need it. The skill is built so that sales and business development staff can self-serve before contacting legal.